A content manager uses an AI chat assistant for headline ideas and first drafts, and suspects she is missing larger uses. Anthropic growth marketer Austin Lau described that habit as common. In a January 26, 2026 Anthropic article, he said most marketers probably approach AI the same way, seeing it only as a way to streamline things like writing copy or brainstorming. What they haven't really thought through, he said, is "the actual areas that they can truly embed tools like Claude into their workflow." His own work illustrates the difference: with Claude Code he built a Figma plugin that replaced repetitive copying and pasting across ad variations, and a custom /rsa slash command for responsive search ads that leads to an upload-ready CSV file.